An unrecorded termination and a missing timesheet look the same in payroll data: a person paid in the previous period does not appear in the current one. The opposite mismatch is a new name with no hire record behind it. Both get flagged, and nobody who is off the roster is ever paid. These are instructions to Claude from the roster check in payroll-prep, one of the skills in Anthropic's Small Business plugin.